**Reference briefing: the tools named for Clay in Claude**

Clay's listing in the Claude marketplace on claude.com names seven tools. Grouped by the verb that starts each name, they fall into three sets.

Three names begin with "find-and-enrich":

- `find-and-enrich-contacts-at-company`
- `find-and-enrich-list-of-contacts`
- `find-and-enrich-company`

Two begin with "add":

- `add-contact-data-points`
- `add-company-data-points`

The last two begin with "get":

- `get-credits-available`
- `get-existing-search`

The first five names each mention contacts, a company or both, which matches the purpose that the listing gives for Clay: prospecting inside Claude, with deep company and contact research done without leaving the conversation. Prospecting here means finding and researching potential customers, and to enrich a record is to add more data to it. The tagline on the listing sums up the scope in three short commands: "Find prospects. Research accounts. Personalize outreach."

The listing also says what users draw on when they work with Clay in Claude, namely Clay's AI agents, its enrichment providers and its contact databases. By the listing's account, these let a user look into target accounts, bring up verified, enriched contact info, and have personalized outreach drafted, with every step happening in Claude.